Claude Code 2.1.301 included three additions in different areas. Vim mode gained the `%` motion, which jumps to the matching bracket and works alone or with d/c/y. In VS Code, Claude's responses now render LaTeX math, including `$$` and multi-line `\[ … \]` blocks as well as inline `$…$` and `\(…\)` math. The `claude-api` skill received OpenTelemetry tracing guidance, which includes setting up trace destinations with the `ant` CLI.